Forty engineers at a payments startup use Claude Code daily, yet the weekly usage digest that a platform developer assembles from session transcripts shows only some of them. The collector logs no errors.

The digest reads the session endpoints of the Compliance API, and how each engineer runs Claude Code decides whether a session appears there. These sessions are not captured:

- sessions authenticated with a Claude Console Developer API key
- sessions run through a third-party cloud platform: Amazon Bedrock, Google Cloud, or Microsoft Foundry
- Claude Code cloud sessions, which run on cloud infrastructure instead of the user's machine, including cloud scheduled tasks (formerly routines)

One exception applies: a cloud session that belongs to a project in the new projects experience is returned by the remote session endpoints, with coverage in beta. Sessions that engineers run on their machines while signed in with their Claude Enterprise account come through the local session endpoints.